The `session.status_run_started` webhook, as used by the Cloudflare Containers demo in anthropics/claude-quickstarts, is only a wake-up signal. When a delivery arrives, the demo's Worker drains everything that is queued in the self-hosted environment, not just the work of the session that triggered the event. As a result, a single delivery recovers any earlier deliveries that were missed, because their work is still waiting in the queue and gets picked up in the same pass.